A solar installer's database holds thousands of saved Claude API responses from panel-yield calculations, but nobody stored the requests. A developer writing an importer must work out which records came from the older sandbox and which from the newer one.

The result type in each record settles it. Claude's code execution tool, which runs code in a sandboxed container, names its results differently by generation:

| Type in the response | Tool version |
| --- | --- |
| `code_execution_result` | Legacy, Python-only `code_execution_20250522` |
| `bash_code_execution_result` | `code_execution_20250825` or later |
| `text_editor_code_execution_*_result` | `code_execution_20250825` or later |

The Bash type reports shell commands, and the text editor types report file operations. This test separates legacy from current and goes no further: `code_execution_20250825`, `code_execution_20260120` and `code_execution_20260521` return the same response blocks, so the type cannot tell those three apart.